A `scheduled_at` timestamp and a `type` of `"schedule"` are grouped together in the example record that the Claude API returns for its beta Run Deployment Now endpoint. The timestamp is written as a string like `"2019-12-27T18:11:19.117Z"`. Both values live in one object within the deployment run, under the field name `trigger_context`:

```json
"trigger_context": {"scheduled_at": "2019-12-27T18:11:19.117Z", "type": "schedule"}
```